**Can I load a prompt into Claude's cache ahead of time without getting an answer back? I assumed `max_tokens` had to be at least 1.**

Yes, you can, and the minimum is 0 rather than 1. In the beta Claude Messages API (`POST /v1/messages`), `max_tokens` is the maximum number of tokens to generate before stopping. Setting it to `0` populates the prompt cache without generating a response. The relevant part of the request body is:

```json
{"max_tokens": 0}
```

Send that alongside the rest of your request, including `messages`. When you do want the model to write a reply, set `max_tokens` to a positive number within the maximum for your model.